Example calls to Update Session Resource, a Managed Agents beta endpoint of the Claude API, carry the same three headers on the Claude API, Claude Platform on AWS and Google Cloud (Anthropic managed). `anthropic-beta` is set to `managed-agents-2026-04-01`, `anthropic-version` to `2026-10-21`, and `Content-Type` to `application/json`.

```
Content-Type: application/json
anthropic-version: 2026-10-21
anthropic-beta: managed-agents-2026-04-01
```